A business journalist in Osaka is drafting a piece on Japanese software firms that are reorganizing around AI, and she needs a short, accurate profile of one that sells accounting and payroll tools.

Money Forward fits her brief. According to Anthropic's case study on the company's use of Claude Code, Money Forward was founded in 2012 and is one of Japan's largest cloud-based financial software companies. It serves more than 17 million individual users and 400,000 businesses. Its products span personal finance, accounting, payroll and invoicing.

For her angle on AI, the case study describes the company as evolving from digital transformation to AI transformation. Its stated goal is to become Japan's leading back-office AI company. She can report that as an aim Money Forward is working toward and attribute the description to the case study.